A university lab coordinator, Beatriz, gets a Monday summary of her group's Slack channels from Claude. The lab closes for the summer break, and she doesn't want empty summaries piling up. She also needs one extra summary today, ahead of the last meeting of the term.

Both needs are handled on the **Scheduled** page, where Claude's scheduled tasks are managed on paid plans. Beatriz reaches it from the left sidebar, from under **Explore**, or at claude.ai/scheduled-task. For today's meeting she runs the task on demand and doesn't have to wait for Monday. Afterward she pauses it for the break, and when the term begins she resumes the paused task from the same page. Pausing is a better choice here than deleting, because deleting a scheduled task may also remove the sessions it started.